To avoid re-explaining a course to an AI assistant, an educator can either keep working in the earlier course (re)design conversation or have it summarized and feed the summary into a fresh conversation. Video transcripts from the training can be supplied as additional context. These are the opening steps of the roughly 50-minute "Creating Learning Materials" exercise in AI Fluency for Educators on Claude Academy, where the earlier conversation is the one from lesson 2.